Rosa maintains an internal tool that sends coding requests to the Claude API. Whenever she edits the prompt, she tries the same two requests by hand, skims the answers and ships the change without knowing whether it helped.

A custom prompt evaluation workflow gives her a systematic way to see how well the prompt performs. Claude Academy's "Building with the Claude API" course begins such a workflow with two steps, in order. First, she writes a solid prompt, the one to be evaluated. Second, she generates test data, a set of inputs to feed into that prompt.

The course's worked example follows this order in Python. It defines a prompt that helps users write AWS-specific code, labels it version 1, generates a list of tasks as test data, and saves the list to `dataset.json` for the evaluation.